Finding and fixing CI/CD-related maintenance issues with minimal human intervention is the task that one medium-sized North American software company handed to an autonomous AI agent. That company runs a CI/CD (continuous integration and continuous delivery) platform handling billions of jobs a year for teams at Okta, Hinge and Hugging Face. The company is CircleCI, and the agent, which it built with Claude, is called Chunk.